Daily site reports at a construction firm are about to be drafted by Claude. The reporting service has a SPIFFE identity issued by SPIRE, and the engineer needs a checklist of what must exist on Anthropic's side before that identity is accepted.

Workload Identity Federation needs three resources. A federation issuer tells Anthropic where the trust domain's signing keys come from. A service account is the Anthropic identity that the workload maps to. A federation rule matches the workload's token (its JWT-SVID) and targets that service account.

One wizard in the Claude Console creates all three. Open the Workload identity page at `platform.claude.com/keys/workload-identity`, click **Connect workload**, and choose **Custom OIDC**. An engineer who prefers scripting the setup can send the same values to the Admin API instead.